**Swapped Opus 4.7 for Opus 5 and changed nothing else**

*Our Claude API requests have never included a `thinking` field. After pointing them at Claude Opus 5, a colleague says we're now running extended thinking. How, when we never asked for it?*

Your colleague is right, because the meaning of an absent `thinking` field changed. On Opus 4.8 and Opus 4.7, omitting `thinking` meant no thinking. On Claude Opus 5, thinking is on by default, and a request without the field runs adaptive thinking exactly as if it had sent `thinking: { type: "adaptive" }`.

To turn thinking off on Claude Opus 5, send `thinking: { type: "disabled" }` explicitly. That setting is accepted only at effort `high` or lower, where effort is the level in `output_config.effort`. Combining it with `xhigh` or `max` returns a 400.